A team translating a large product catalog puts a spending cap on each job. One night the job goes quiet and their script, seeing an idle session, publishes a half-translated catalog.

The job is a Claude Managed Agents (beta) session whose agent started a workflow run, the background execution of a program that runs many agents. A paused run doesn't keep the session `running`, so the session can go idle while the run is still open. At the budget, for example, the session goes idle with stop reason `budget_reached`. The work isn't done until the run ends, which the event `workflow_run.status_ended` reports.

The script should read the stop reason before publishing anything. On `budget_reached`, a `user.message` returns 400 until the budget is raised or removed. Raising or removing it also resumes runs that the budget paused, unless an interrupt also paused them.